Testers of a trail-mapping app found a snag. They added its connector in Claude and clicked **Continue with Claude**, but the app's sign-in attempt came back refused, and the app threw away the whole connection even though some testers had a password they could have used.

For connector sign-up in the beta for signing in with Claude, the app's sign-in request goes to `auth.claude.com` to ask who the person is. When that request returns `access_denied`, the authorization server should keep Claude's request, which is the saved request for access to the person's account. It then shows the app's login page with a way to cancel.

A hiker who logs in another way goes on to the permission screen. If the hiker cancels, the server redirects to the `redirect_uri` from Claude's request with Claude's `state` and `error=access_denied`.